"Only the Claude Opus 5.6 calls get stored, right?" asks a developer at a concert-ticketing company. The organization has legacy zero data retention (Legacy ZDR), and he plans to enable 30-day retention in the default workspace, where a seat-finder bot calls Claude Opus 5.6 and other jobs call models with no retention requirement.

The answer is no. Claude Opus 5.6 is a Covered Model, requiring 30-day retention unless the organization qualifies otherwise, but the setting belongs to the workspace. Once on, it covers the workspace's requests to every model, Covered or not. Other workspaces in the organization keep Legacy ZDR.

The default workspace carries an extra effect. Some apps let people sign in with a Claude Console account without choosing a workspace; their requests fall back to the default workspace, so retention can cover them too. Enabling retention in a different workspace for the bot avoids that.